**Our CI matrix runs 3.8, 3.9, 3.10 and 3.11. I'm adding Claude API calls to the project. Do all four jobs survive?**

Only two of them do. The Anthropic Python SDK, the client library for the Claude API, requires Python 3.10 or later, so the 3.8 and 3.9 jobs fall below its minimum and should come out of the matrix. The 3.10 and 3.11 jobs meet the requirement.

In those remaining jobs, the base package installs with one command:

```bash
pip install anthropic
```

The name on pip is simply `anthropic`. Optional extras exist for certain cloud platforms and for async performance, but the base package is the starting point.